To show how valuation shifts with its inputs, Claude is told to build a Word table with WACC (weighted average cost of capital) values down the rows and terminal growth rates across the columns, read from the financial model's Sensitivity Analysis tab. A mandatory sensitivity heatmap chart and a waterfall chart go with it, as does a table of Assumption, Value and Source taken from the DCF tab. Together these fill out the DCF Analysis (discounted cash flow) portion of Phase D in Task 5 of the initiating-coverage skill, in Anthropic's financial-services repository.